Either a written description or a pushed branch is enough to carry a session's work into a Claude Code project without any menu option. With a new or existing project open, you can explain in the project conversation what the session was doing. Alternatively, push its branch, add the repository to the project, and give Claude the branch's name. This manual route is what to use when both **Continue in project** and **Move to project** are missing for the session. Projects are in public beta.